Rosa manages a consulting team and has asked her analyst for a table showing who was invited to their Anthropic organization, by whom, and when each invitation lapses. The analyst needs to know what a single record holds.

The example response for the Claude API's List Invites endpoint, `GET /v1/organizations/invites`, shows one invite object:

```json
{
  "id": "invite_015gWxCN9Hfg2QhZwTK7Mdeu",
  "accepted_at": "2019-12-27T18:11:19.117Z",
  "created_by": {
    "type": "user_actor",
    "user_id": "user_01WxYzAbCdEfGhJkMnPqRsTu"
  },
  "email": "user@example.com",
  "expires_at": "2024-11-20T23:58:27.427722Z",
  "invited_at": "2024-10-30T23:58:27.427722Z",
  "rbac_group_ids": [
    "string"
  ],
  "role": "admin",
  "status": "pending",
  "type": "invite"
}
```

For Rosa's table, the analyst takes the recipient from `email`, the creator from the `user_id` inside `created_by`, and the dates from `invited_at`, `expires_at` and `accepted_at`. The `role` and `status` fields fill two more columns. The object also carries `id`, `rbac_group_ids` and a `type` of `"invite"`.